A CLAUDE.md file is where Anthropic's guide "The Founder's Playbook: Building an AI-Native Startup" advises Launch stage founders to document the architectural decisions they made during the MVP (minimum viable product) stage. The guide describes these as the decisions that lived in the founder's head because there was no time to write them down. Recording them ensures that every future Claude Code session starts from a shared understanding of how the system was designed and why.